`role` is the field in a Zoom Meeting SDK JWT signature's payload that sets how the app joins a meeting. A value of 0 means participant, so the app joins as an attendee. A value of 1 means host, and it requires being the meeting owner or having the host key. The Zoom plugin for Claude annotates the field this way:

```javascript
role: role,            // 0 = participant, 1 = host
```